The "Import your Skilljar progress" option in Claude Academy brings over history from Anthropic's old course site, anthropic.skilljar.com. It appears as a banner on Your learning, and the same option is in Settings. To use it, the learner signs in to Academy with a Claude account whose email matches the one used on anthropic.skilljar.com. A free Claude account can be created with that email for this purpose.